**We'd like retries off everywhere in our PHP app, except for one call that should try harder. Possible?**

Yes, the `maxRetries` request option in the Anthropic PHP SDK works at both levels. Set on the `Client`, it becomes the default for all requests, and `0` disables retries. Passed to a single call through `requestOptions`, it configures that request alone:

```php
use Anthropic\Messages\Model;
use Anthropic\RequestOptions;

// Default for all requests: no retries
$client = new Client(requestOptions: RequestOptions::with(maxRetries: 0));

// This request only
$result = $client->messages->create(
    maxTokens: 1024,
    messages: [['role' => 'user', 'content' => 'Hello, Claude']],
    model: Model::CLAUDE_OPUS_5_6,
    requestOptions: RequestOptions::with(maxRetries: 5),
);
```

Left unset, the SDK retries eligible Claude API errors up to two times.